**Event sequence of a streamed progress update**

A progress update (Claude API beta; Claude Opus 5.5 is one supported model) is Claude's note before a tool call. It streams as `thinking_delta` events and then a `signature_delta`, ahead of the tool call's block:

```sse
event: content_block_delta
data: {"type":"content_block_delta","index":1,"delta":{"type":"thinking_delta","thinking":"Tokens in auth.py last an hour. Checking whether session.py refreshes them."}}

event: content_block_delta
data: {"type":"content_block_delta","index":1,"delta":{"type":"signature_delta","signature":"Es8CCkYICxIM..."}}
```

With `display: "updates"` and its beta, a block can be treated as an update as soon as a delta carries text. Several seconds of waiting beforehand is normal.